**Q: I track conversation size with just `usage.input_tokens`. With prompt caching on, is that enough for deciding when to compact?**

The traditional compaction example in the Claude Cookbook recipe "Session memory compaction" (Python, Anthropic SDK, `claude-sonnet-4-6`) uses three numbers. After each response, it adds `input_tokens`, `cache_read_input_tokens` and `output_tokens` to approximate the context size before the next user message:

```python
cache_read = getattr(response.usage, "cache_read_input_tokens", 0) or 0
total_input = response.usage.input_tokens + cache_read
self.current_context_window_tokens = total_input + response.usage.output_tokens
```

The `getattr(..., 0) or 0` pattern yields zero when the field is missing or empty. The example also treats `cache_read > 0` as the sign that the prompt cache was used. The resulting total is an approximation, not an exact count.